**Model Access in Amazon Bedrock**

Model Access is the page in the AWS Console, found under Bedrock > Model Access, where an AWS account requests access to Anthropic models. Requesting access there is how you subscribe to Claude before calling it on Amazon Bedrock's `bedrock-runtime` endpoint through the `InvokeModel` or `Converse` APIs. Which Anthropic models are offered depends on the AWS region, and AWS publishes the latest information in its documentation on model availability by region.